**Controlling cleanup of custom worktrees in Claude Code**

By default, Claude Code builds isolated working copies with git and cleans them up on its own using `git worktree remove`. A team on another version control system, such as SVN, can replace the creation step with a `WorktreeCreate` hook. That team then needs a matching way to decide how those directories are torn down. The hook event for this job is `WorktreeRemove`, which Claude Code runs while cleaning up a worktree made by the `WorktreeCreate` hook. Configure both together.